A brief network or service problem can make Claude Code's GitHub App preflight check fail. Since the cause is temporary, retrying shortly is the recommended response when you want to start from GitHub. Claude Code marks this case with the word "transiently" in its message: `The GitHub App preflight failed transiently (network or service hiccup) — retry in a moment to start from GitHub instead`.